A ticket titled "clean up the old preview header" landed on a developer at a dog-grooming appointment app. The app manages instruction folders for Claude, and he needs to size the work.

The folders are Agent Skills. The Skills API is out of beta, and migrating is optional: requests that send `skills-2025-10-02` keep working with the beta response shapes. The migration has four steps.

1. Drop `anthropic-beta: skills-2025-10-02`; in the Python SDK, call `client.skills` instead of `client.beta.skills`.
2. Rename `display_title` to `display_name` and `latest_version` to `latest_version_id`, and read `source.type`.
3. Replace stored epoch-microsecond versions with the version's `id`, or use `latest`.
4. Review delete calls, because `DELETE /v1/skills/{skill_id}` now deletes every version along with the Skill.

Step four changes behavior: the beta refused such a delete while any version existed, so code that relied on the refusal needs its own check.